**I noticed Anthropic pulled the Slack × Claude Managed Agents app out of claude-cookbooks. I'm guessing that means all the Slack material left, including the data bot notebook I was learning from?**

No, the notebook stayed. The Slack × Claude Managed Agents example moved to `anthropics/claude-quickstarts` because of its format: the claude-cookbooks README explains that it "is a runnable app rather than a notebook, and runnable apps belong in" claude-quickstarts. The `anthropics/claude-cookbooks` repository keeps the notebook demos, and `slack_data_bot.ipynb` is one of them. That notebook wraps a data analyst agent, built on Anthropic's hosted Claude Managed Agents runtime, in a Slack bot: you mention it with a CSV, get the report in-thread, and replies continue the same session.